**One leftover field is enough for a 400**

Consider a Claude API request that has dropped `temperature` and `top_p` but still sends `top_k`. It comes back with a 400 error if it uses the API version in which these parameters are removed. All three have the status Removed there, and the presence of any single one causes the failure, whichever model the request names. The version in question is `2026-10-21`.